The sample notice in the appendix of the GNU General Public License v3.0 opens with two template lines:

```
<one line to give the program's name and a brief idea of what it does.>
Copyright (C) <year>  <name of author>
```

It then states that the program is free software that can be redistributed and modified under "either version 3 of the License, or (at your option) any later version". A no-warranty statement follows, and the notice ends by pointing to https://www.gnu.org/licenses/ for anyone who did not receive a copy of the license. THIRD_PARTY_NOTICES.md in anthropics/skills reproduces the template.